A FinOps analyst tracking Claude spend and a security analyst auditing activity need different data. The first wants usage and cost rolled up into aggregates, as IT and platform teams also do. The second, like legal and compliance staff, wants one record per event. Aggregated figures come from the Claude Enterprise Analytics API or the Claude Code Analytics API. Per-event records come from Anthropic's Compliance API.